The Claude for Legal Individual Contributor License Agreement v2.2 states that Anthropic, PBC must have on file a signed Contributor License Agreement, abbreviated CLA, from each Contributor. The stated reason is to clarify the intellectual property license granted with Contributions from any person or entity. According to the agreement, it exists for the protection of the Contributor as well as the protection of Anthropic and its users.